A telecom field-service team has a Python prototype of its technician assistant and is porting the worker to TypeScript, with Go under consideration. The developer needs matching function names for two jobs: adapting the internal tool server's tools, and keeping the agent's built-in tools.

In a Claude Managed Agents (beta) self-hosted sandbox, the worker converts tools from a Model Context Protocol (MCP) server with an SDK helper and registers them next to the built-in toolset:

| Language | Convert MCP tools | Built-in toolset |
| --- | --- | --- |
| Python | `async_mcp_tool()` | `beta_agent_toolset_20260401()` |
| TypeScript | `mcpTools()` | `betaAgentToolset20260401()` |
| Go | `mcp.NewBetaTools()` | `agenttoolset.BetaAgentToolset20260401()` |

The Python prototype combines them in the factory passed to `EnvironmentWorker`:

```python
mcp_tools = [async_mcp_tool(tool, mcp_session) for tool in listed.tools]
tools = lambda env: [*beta_agent_toolset_20260401(env), *mcp_tools]
```

Here `listed` is the result of `mcp_session.list_tools()`. Go names the worker's factory `ToolsFunc`.